**Design note: team-wide permission settings for Claude Code**

*Context.* Claude Code offers six permission modes (`default`, `acceptEdits`, `plan`, `auto`, `dontAsk`, `bypassPermissions`), and the `defaultMode` setting picks the one that new sessions use. Our developers work on their own laptops, and some leave sessions running unattended.

*Decision 1: turn off `bypassPermissions`.* That mode skips permission prompts, including those for writes to protected paths like `.git` and `.claude`. The actions no mode auto-approves are the exception, and the cross-session messaging safeguards stay in force. It belongs only in isolated environments such as containers or VMs, and our laptops aren't isolated. The companion key `permissions.disableAutoMode`, also set to `"disable"`, would turn off `auto` mode, which we are leaving available.

*Decision 2: deny instead of waiting.* With `permissions.denyInsteadOfPrompting` set to `true`, a call that would wait on a prompt is denied and the unattended session continues. It applies under whatever mode the developer is in, whereas `dontAsk` is a separate mode. The key goes in user or managed settings.

```json
{
  "permissions": {
    "disableBypassPermissionsMode": "disable",
    "denyInsteadOfPrompting": true
  }
}
```

We place this in managed settings, where the disable keys are most useful because they can't be overridden there.

*Rejected option: `Edit(*)` as a boundary.* An allow rule like `Edit(*)` isn't a dependable way to confine a file tool to the working directories. Versions before v2.1.317 treat it as the bare name `Edit`, and later versions can too if Anthropic turns the working-directory limit off. We will block file-tool reads and writes outside the working directories instead.